**Two back-to-back Messages API calls share almost the same prompt, yet the second one didn't hit the cache. Will the Claude API point to what changed?**

Yes, through cache diagnostics, which launched in beta on May 13, 2026. Prompt caching depends on a prefix of the prompt matching from turn to turn, and this feature located the spot where the match broke. A Messages request identified the earlier turn in `diagnostics.previous_message_id`:

```json
{
  "diagnostics": {
    "previous_message_id": "<ID of the previous message>"
  }
}
```

Because the feature was in beta, the request also had to include the `cache-diagnosis-2026-04-07` beta header. The API then reported a `cache_miss_reason` explaining where the prompt cache prefix diverged from the previous turn.